A job board rewrites thousands of old listings overnight with an agent, while a cron script asks every few seconds how far along it is and the site's résumé-tips feature keeps calling Claude. The developer wonders whose quota all this draws on.

The rewrite is a workflow run in Claude Managed Agents: one execution of a program the agent wrote to run many agents (dynamic workflows, beta). Its work counts toward rate limits the organization already has. Model requests from the run's threads count toward the Messages API rate limits for the model each thread uses, alongside the résumé-tips traffic, so the developer should leave room or request higher limits.

The cron script draws on something else. Requests that retrieve or list the session, its threads and their events count toward the read limit for Managed Agents endpoints. Following the session's event stream replaces the polling.